# Troubleshooting: an automatic raise looks expired but the limit is still high

**Applies to:** List Effective Spend Limits in the Claude API, `GET /v1/organizations/spend_limits/effective`. The endpoint supports Claude Enterprise organizations only, not Claude Console organizations.

**Symptom.** A member's row shows an `auto_raise` object whose `expires_at` has already passed, yet `amount` still shows the raised figure.

**Cause.** This is expected. `auto_raise` describes an automatic raise on a limit, and `expires_at` is the RFC 3339 datetime at which the raise lapses: the beginning of the limit's next period. Anthropic reverts the limit some time after that moment, and the raised amount stays in place until it does. A past timestamp is valid.

**Find out what comes next.** Read `auto_raise.reverts_to`:

- Type `amount`: the member held a per-user limit before the raise. The revert brings back that earlier value, given in `reverts_to.amount`.
- Type `inherited`: the member had no per-user limit for this period beforehand. The revert deletes the limit, and any inherited limit governs again.

**Find out where the raise came from.** `auto_raise.spend_limit_increase_request_id` is a tagged ID beginning with `slir_`. It points to the spend-limit increase request whose automatic approval set the limit.

**Related symptom: `auto_raise` is `null` on the row being inspected.** Check which row it is. The endpoint returns a separate row for every member-and-period combination that resolves a limit, and each row has its own `source`, the scope the limit was inherited from. `auto_raise` is populated only when two conditions hold together: `source` is the member's own per-user limit (type `user`), and that limit carries an automatic raise. A row whose `source` is an RBAC group or a seat tier, for instance, always has `auto_raise` set to `null`.